Bram's Claude Code extension starts a small local preview server. Users reported that the server kept running after they disabled his plugin, and again after Claude Code relaunched itself when they ran /tui.

His cleanup belongs in a `session.end` hook, and Claude Code 2.1.333 (November 30, 2026) widened when that event fires for mods (a mod is code carried by a plugin). From that release, Claude Code raised `session.end` when it restarts itself, as on /tui. It also raised the event when the mod's plugin is turned off or uninstalled, using the new reason `unload`.

Bram shuts the server down in his `session.end` hook, which covers both reports. If he wants to do extra cleanup only when the plugin is turned off or removed, he checks for the reason `unload`.